Complex logic about a JWT, a fixed set of claim values, or the token's subject: any one of these can anchor a rule that grants Claude API access through Workload Identity Federation. They correspond to `condition` (written in Common Expression Language, or CEL), `claims` (a map whose values must match exactly), and `subject_prefix`. A federation rule needs one or more of the three. Checking the intended audience is an extra filter, done with an exact `audience` value, and it cannot stand as the rule's sole matcher.